**Moving a memory to a new path with a condition attached**

Suppose an update in the beta Memories API for Claude Managed Agents memory stores gives a memory a new `path` and also carries a condition. The condition is checked against the content that the memory holds now; the destination path is not what it describes. The reason is that the condition object, `BetaManagedAgentsPrecondition`, is an assertion about the present state of the memory under update.